**A conversation at the desk: getting Claude to write an Agent Skill**

*Priya has just finished a BigQuery analysis with Claude. Tom suggests saving the know-how as an Agent Skill, a `SKILL.md` file that Claude reads when it becomes relevant.*

**Priya:** I've never written one. Where does the content come from?

**Tom:** Scroll up. You solved this with normal prompting and no Skill. What did you have to tell Claude along the way?

**Priya:** Table names, field definitions, a few query patterns. I said "always exclude test accounts" more than once.

**Tom:** Context, preferences and procedural knowledge like that are the reusable pattern. Whatever you kept repeating deserves particular attention. The instance you worked with plays the role called Claude A, the one that helps author the Skill.

**Priya:** Do I need to load a system prompt about the format first, or some "writing skills" skill?

**Tom:** Neither. Claude models handle the Skill format and structure natively. Ask for a Skill and you get properly structured `SKILL.md` content, with appropriate frontmatter and a body.

**Priya:** Why let Claude draft instructions for Claude?

**Tom:** Claude models can write effective agent instructions, and they can identify what information an agent needs. That's why the most effective development process involves Claude itself.

**Priya:** What do I type?

**Tom:** Name the pattern and the parts you want kept: "Create a Skill that captures this BigQuery analysis pattern we just used. Include the table schemas, naming conventions, and the rule about filtering test accounts."